Jonas, a frontend developer, pasted a line into `~/.claude/settings.json` to make Claude Code link up with his editor at launch. Nothing changed. He tried the project's `.claude/settings.json` next, with the same result.

The key he used, `autoConnectIde`, is one of Claude Code's global config settings. This group of keys is saved in `~/.claude.json`, not in a settings file, and Claude Code ignores them anywhere else, `settings.json` included. The similar names make the two locations easy to confuse.

Jonas moves the key into `~/.claude.json`:

```json
{
  "autoConnectIde": true
}
```

Editing that file by hand is allowed, though often unnecessary, because Claude Code and the `/config` command write most global config keys for you. From a terminal outside VS Code or JetBrains, he could have changed this one through `/config`.